**I manage spend for my team and I'd like one place to check where we stand on Claude API costs. Is there a page for that, or do I wait for an invoice?**

There's no need to wait. The Billing page in the Claude Console, at platform.claude.com/spending/billing, has this information. For prepaid usage credits, it shows your organization's available credit balance along with its credit usage. If your organization is on monthly invoicing, meaning it's billed in arrears under an arrangement with Anthropic's Sales team, the same page lets you view the charges for the current billing period before the invoice arrives at the end of the calendar month.